**How to manage a workspace with the Claude Admin API in Python**

These steps use the Admin API, which administers an Anthropic organization, through a Python SDK release from August 26, 2026 or later. The default client reads an Admin API key (`sk-ant-admin...`) from `ANTHROPIC_API_KEY`.

**1. Create or find the workspace.** Workspaces are served at `/v1/organizations/workspaces`. The accessor `client.beta.organization.workspaces` has five methods: `create`, `retrieve`, `list`, `update` and `archive`. From a shell, use `ant beta:organization:workspaces` with `create`, `list`, `update` or `archive`.

**2. Manage who belongs to it.** Call `add`, `list`, `update` or `remove` on `client.beta.organization.workspaces.members`. Those methods map to `/v1/organizations/workspaces/{id}/members`, and the CLI equivalent is `ant beta:organization:workspaces:members add|list|update|remove`.

**3. Check its rate limits.** Pass the workspace ID to the nested rate-limit list, which calls `GET /v1/organizations/workspaces/{id}/rate_limits`:

```python
limits = client.beta.organization.workspaces.rate_limits.list(workspace_id)
```

The CLI command is `ant beta:organization:workspaces:rate-limits list`, spelled with a hyphen where Python has an underscore. This list is paginated, so do not assume that one response holds everything.

**4. Attach a customer-managed encryption key (CMEK), if one is used.** The attachment is an ordinary update of the workspace, with the external key's ID as a parameter:

```python
client.beta.organization.workspaces.update("<workspace-id>", external_key_id="ekey_...")
```

**5. Retire the workspace.** Use `archive`, either as `client.beta.organization.workspaces.archive` or as `ant beta:organization:workspaces archive`.